A vinyl record marketplace wants catalog numbers in which the same two letters appear at the start and the end. The developer wrote a regular expression that refers back to its first captured group, put it in the schema of a tool marked `strict: true`, and the Claude API refused the request. The message began as follows, with varying text in place of the dots:

```text
Unsupported regex feature in pattern field: ...
```

The error means that a strict tool's `pattern` uses a regex feature that strict mode can't compile. Examples are a backreference (the cause here), a word boundary, or a large `{n,m}` range. The fix is to simplify the pattern. The marketplace can reduce it to two letters, digits and two letters, and compare the two letter pairs in its own code.